Being unable to edit the system prompt, tools or fixed parameters in Claude's tool runner (the beta SDK agentic loop helper) can come from a default you never chose. Where the feature is available, the runner works on a message thread, and threads forbid those three edits. Creating the runner without a thread lifts the ban. A second cause remains separate and still applies on models that have it: preserved thinking.